Auto is Claude Code's hands-off permission mode. Claude runs on its own, and a separate classifier model reviews most actions before they execute. The classifier's job is to guard intent: it looks for moves that escalate beyond what the user actually asked for. Its review covers most actions, not every one, and it does not judge whether the code Claude writes is correct.